To tell whether a person owns a Schwab account or only has authority over it, a read needs that person's `role`. Two Schwab tools accept a name, but one of them, `schwab-as-list-accounts`, returns no role. For that reason the Schwab read rules in the Claude for Financial Advisors plugin send Claude to the other tool, searching for each member of the household by name and reporting every holder with Schwab's stated role. That tool is `schwab-as-list-account-owners`.